A ticket arrives with instructions buried in it, and the agent triaging support tickets obeys them. In this Claude Managed Agents example, the administrator's remedy is to reduce the agent's tools by switching off those it has no need for. Other findings carry their own recommendation under **What to do**. The feature that flags the agent is risk detection, and it marks this session as high-risk.